**Q: A colleague told me every Claude plan has Premium and Standard seats, but I don't see those on our Enterprise account. What gives?**

Premium and Standard exist on only two plans: the Claude Team plan and the seat-based Enterprise plan. Usage-based Enterprise plans use different seat types. The usage-based Enterprise plan with two seat types offers Chat and Chat + Claude Code. The usage-based Enterprise plan with a single seat type has just one, named Enterprise.

The distinction matters when you provision users from your Identity Provider (IdP) with group mappings. Plans with two seat types can optionally map an IdP group to each one, while on single-seat Enterprise seat type mapping does not apply.